**`ANTHROPIC_DEFAULT_OPUS_MODEL` and automatic fallback on cloud providers**

On Amazon Bedrock, Google Cloud's Agent Platform, and Microsoft Foundry, setting the `ANTHROPIC_DEFAULT_OPUS_MODEL` environment variable to an Opus model ID is the first step in enabling Claude Code's automatic fallback, which re-runs a request flagged by a safety classifier on another model.

```bash
export ANTHROPIC_DEFAULT_OPUS_MODEL="<your Opus model ID>"
```

Set it for Fable and Sonnet sessions too. Flagged requests that fall back to Opus re-run on the version you set. The remaining setup depends on which model your session runs on.